AWS infrastructure is the processing and storage location for content sent through Claude Platform on AWS, the Claude API offering that Anthropic operates and AWS Marketplace bills. Anthropic does the processing and storing there, and the content includes prompts and outputs. One group of workspaces is an exception: for any workspace created before September 18, 2026, 00:00 UTC, Anthropic might process and store the content outside AWS. How content and metadata are processed and stored is described in Anthropic's data use policies at https://www.anthropic.com/legal.